A business school student is writing a paper on how European software firms get a new AI supplier approved internally. He picks Magnific, the AI creative platform based in Málaga, Spain, and asks what won over the departments outside engineering.

Anthropic's case study on Magnific names two things. The first was zero data retention. The second was the option to run Claude through Magnific's existing Google Cloud agreement, on Vertex AI. Together these cleared Claude with three parties at Magnific: Legal, the data protection officer and Finance.

That approval sat alongside the technical case. Magnific had tested frontier and open models side by side in blind human evaluations, and in July 2026 it made Claude Opus the default for enterprise users of its main agents.